A contract-summarizing tool for landlords wants its web address to advertise the AI behind it. The founder has found a cheap domain that spells the model's name with a digit in place of a letter, and plans to move the live product there.

That address would cost the product its public login. For a live OAuth app that uses Sign in with Claude (in beta), only test users can sign in if the homepage's hostname contains or imitates `claude` or `anthropic`. A lookalike spelling is an imitation, and a hostname such as `anthropic-leases.example.com` contains the word outright. Choose a hostname built on the product's own name. Note too that any change of homepage hostname in the Claude Console limits sign-in to test users until Anthropic approves it.